An on-call engineer named Tomás edits the settings of his team's running Claude sign-in and routing service to change the notice that developers see at login. He saves the file and signs in again, but the old text is still there, so he suspects a typo.

The behavior is expected. The Claude apps gateway reads its configuration file, conventionally `gateway.yaml`, only once, at startup. An edit made while the process is running isn't picked up until the gateway starts again. The command that starts it, and that names the file to read, is:

```
claude gateway --config /path/to/gateway.yaml
```

Tomás restarts the gateway with this command, and it reads his revised `login_notice` section, the optional section that holds the sign-in notice.